**Getting visual content to appear in Claude**

Visual content in the Claude apps, such as weather displays, recipe cards and custom visuals (beta), appears without any special action in the request. Claude decides from the question whether a visual response is appropriate, so asking naturally is enough. When the reply is text and a visual was wanted, rephrasing can help: try "Show me a recipe for chocolate chip cookies" instead of "Do you know any chocolate chip cookie recipes?" Weather and recipe visuals still require web search to be enabled, and these visuals are available on web and desktop only.